Calling Get Workspace in the Claude Admin API with a workspace ID reveals whether that ID is the organization's default workspace. Take the ID from the `anthropic-workspace-id` header of a Claude API response, pass it to Get Workspace, and authenticate with an Admin API key. The default workspace is the one whose result contains this field:

```json
"name": "Default"
```